**Choosing numeric targets for model performance**

A team deciding what score its model must reach should look to expert knowledge, AI research, its prior experiments and industry benchmarks when fixing the number. The measures that receive such targets include precision, recall, accuracy, F1 score and gain over a baseline. Together these are the quantitative success metrics described in the evaluation answers of Anthropic's Claude Cookbook guide "Retrieval augmented generation", published July 2, 2024.